**Catching tool servers that Claude Desktop adds after your rollout**

Months ago, Hana, a systems administrator at a university research lab, blocked all the extra tools the desktop app gives Claude. After an app update, a graduate student mentions that Claude used an ability she has never heard of, and she has no idea what it is called internally.

Claude Desktop can add new MCP servers of its own to Code tab sessions over time, so a fixed deny list can fall behind. To learn a server's name, Hana looks for `mcp_server_name` in `tool_decision` events. She then adds a permission deny rule for each new Desktop server to her managed settings, replacing every space or `.` in the name with `_`. If a server were reported as `Example Tool.v2`, a made-up name, the rule would read:

```json
{
  "permissions": {
    "deny": ["mcp__Example_Tool_v2"]
  }
}
```